Simulating ten rounds of a prototype takes a board-game designer's assistant a second, while a hundred thousand rounds take minutes. The developer considers splitting `simulate_games` into a fast tool and a slow one.

One tool is enough with async tools on the Claude Messages API. Nothing in a tool's definition marks it as async. The application chooses for each call, by sending a first `tool_result` with `status: "running"` and the outcome later. Three example patterns are:

- Answer every call of a slow tool with a running result.
- Send a running result only if the tool hasn't finished after a few seconds.
- Let Claude choose through a tool input that you define, such as `run_in_background`.

The second pattern suits this simulator, since an ordinary result is simpler for calls that return in seconds. Declare the wait tool (`wait_20261101`, named `wait`) from the conversation's first request, because adding it later invalidates the prompt cache.